Can you skip testing before shutting down one of the clusters or hosts behind a Claude Enterprise MCP tunnel? Only if calls are already failing on all installs. In any other case, have Claude call a connector tool again and again while you read the log of an install that will stay, using its own cluster context, name and directory. Stop the departing install once that `mcp-proxy` log shows `request completed` with `200` or `202`.